Before mounting a repository in a Claude Managed Agents (beta) session, trim its address to host, owner and repository name over HTTPS. For owner `org` and repository `backend`, that gives `https://github.com/org/backend`. Drop any trailing `.git`, and rewrite SSH URLs in the HTTPS form. The `url` field of the `github_repository` resource accepts only the pattern `https://github.com/<owner>/<repo>`, and any other form is rejected with an `invalid_request_error`.